Before handing over her notes from twelve teacher interviews, Marta, a designer at an education startup, wants to know what will happen to them and at which points she will be asked for input.

The synthesize-research skill, part of the product-management plugin in Anthropic's anthropics/knowledge-work-plugins repository, lays out a workflow of five steps for Claude:

1. Gather research inputs.
2. Process the research.
3. Identify themes and patterns.
4. Generate the synthesis.
5. Review and extend.

Marta is involved at both ends. In the first step the skill has Claude ask what she has and what decisions the research will inform. The middle three steps move from extracting observations out of each source, to grouping them into themes, to writing a structured synthesis. In the fifth step Claude is told to ask whether any findings need more detail or different framing.